**Check the certificate, then restart or reload the proxy** verifies the stored `tls.crt` against your new certificate authority (CA) when you replace a self-supplied CA on a Claude Enterprise MCP tunnel. On Helm, run this in each cluster from the directory holding the new `ca.crt`:

```bash
kubectl -n mcp-tunnel get secret mcp-tunnel -o jsonpath='{.data.tls\.crt}' | base64 -d |
  openssl verify -no-CApath -no-CAstore -CAfile ca.crt &&
  kubectl -n mcp-tunnel rollout restart deployment/mcp-tunnel &&
  kubectl -n mcp-tunnel rollout status deployment/mcp-tunnel
```

Wait until `kubectl -n mcp-tunnel get pods -l app.kubernetes.io/component=gateway` lists no old pod. Without `OK`, revoke nothing, fix any setup error and repeat the issuing step, keeping the old Secret name in your records.